A team at a language school runs a server that offers hundreds of prompt templates to teachers' AI tools. Old templates rarely change, while new ones keep appearing at the end of the list. Amara, the developer, wants clients to keep the older part for a long time but check the tail often.

Caching hints in the Model Context Protocol (MCP) specification, version 2026-07-28, allow this. The `ttlMs` field gives the milliseconds for which a client may treat a result as fresh, and servers MAY return different `ttlMs` values on different pages, for example a longer one for the early pages of a stable list and a shorter one for the final page. Amara sets `ttlMs: 300000` (five minutes) on early `prompts/list` pages and a smaller value on the last. Each value MUST be `>= 0`, and `cacheScope` MUST stay the same across all pages of the request.